A podcast network's engineer wants an agent to reorganize the scripts that encode episodes, and she plans to launch it on the server that stores the master recordings. She assumes that any command Claude asks for will run inside some protective container.

Anthropic's orchestration mode example for the Claude API (Python, `claude-opus-5-6`) provides no container. The model requests commands through the Anthropic-defined `bash_20250124` tool, and the application's own handler executes them locally. Each command has exactly the permissions of the process that started the example, so if her account can delete the recordings, a requested command can too. The handler says so in its docstring:

```python
def run_bash(command: str) -> tuple[str, bool]:
    """Run a shell command and return (output, is_error). No sandbox: example code only."""
```

She can study the handler as a pattern, but any isolation has to come from how she runs it.